A gym-scheduling product is adding a "Disconnect Claude" button. The code behind the button knows the customer's record and the ID of the link, but the tokens live in a different service, so the developer expects to build a lookup first.

The revocation endpoint of Claude Platform OAuth (beta), `https://auth.claude.com/v1/oauth/revoke`, follows token revocation (RFC 7009) and accepts more than tokens. It also takes a connection ID, which names the record of a link to the app and starts with `ocon_`. The third choice is a user profile ID, which names the record in the developer's own Claude organization that represents the customer.

The `POST` body carries client authentication plus exactly one of `token`, `connection_id`, or `user_profile_id`. Sending none, or more than one, returns `invalid_request`. If a user profile has too many connections for one request, the developer ends the remainder by `connection_id`.